On her first on-call shift, Mei watches a new container's logs and sees a message about waiting for a lock. The container is her company's Claude apps gateway, the self-hosted service between Claude Code and the model provider, and she can't tell whether it is stuck.

That line belongs to a normal start. On a fresh database, the gateway writes these to stderr in order:

1. a `config.load` event
2. a `waiting for migration lock` line
3. lines such as `migration 1 applied` and `migration 8 applied`
4. a startup banner
5. `claude gateway listening on http://0.0.0.0:8080`

If the waiting persists, another replica may be migrating, and Mei checks `pg_locks` in PostgreSQL for key 6775156. Should boot exit before the listening line appears, the last line of stderr names the problem.